At a theater box-office vendor, one tool built on Claude Fable 5.1 controls a desktop seating app through computer use, and another answers questions like "pull the venue map, the price list and the refund rules." The second tool fetches all three items in a single turn. The first often does one thing per turn, even when the next steps don't depend on each other.

Both patterns are expected for Claude Fable 5.1. If a request spells out several things to fetch, the model usually issues those tool calls in parallel. In custom coding agents, bash-and-editor harnesses and computer use, the next independent calls tend to follow from the task without being named, and there the model might request them one per turn. Answer quality is unaffected. A one-sentence batching nudge at the end of the current request addresses the extra turns.